`DefaultConfig` on `anthropic.BetaManagedAgentsAgentToolset20260401Params` carries the default settings of the built-in agent toolset in Claude Managed Agents, including its permission policy. In the Go SDK, `PermissionPolicy` is a union, and setting its `OfAuto` variant to an empty `anthropic.BetaManagedAgentsAutoPolicyParam` selects the auto policy. The toolset is an entry of `Tools` in `client.Beta.Agents.New`.

```go
OfAgentToolset20260401: &anthropic.BetaManagedAgentsAgentToolset20260401Params{
    DefaultConfig: anthropic.BetaManagedAgentsAgentToolsetDefaultConfigParams{
        PermissionPolicy: anthropic.BetaManagedAgentsAgentToolsetDefaultConfigParamsPermissionPolicyUnion{
            OfAuto: &anthropic.BetaManagedAgentsAutoPolicyParam{},
        },
    },
},
```